**Q: New to this. Which credential options should I learn about for Claude Code's self-hosted Agent Proxy? Is it only a file on disk?**

A secrets file is one of four topics. The self-hosted Agent Proxy, a public beta component that the runners in a Claude Code self-hosted environment use to reach allowed hosts, covers credentials under these headings:

- secret references
- the secrets file
- cloud secret managers
- the proxy's own AWS and Google Cloud identities

So a file isn't the whole picture, and if you already use a cloud secret manager, that is part of the proxy's credential handling too. Secret references have a second role: along with redaction and request hooks, they limit what Anthropic receives from the proxy.